# How to write one request builder for models with different thinking rules

A Python service that routes Claude Messages API traffic to several models can't treat "thinking off" as a universal switch. Whether `thinking: {"type": "disabled"}` is accepted depends on the model and on `output_config.effort`, the level (`low` through `max`) that controls how many tokens Claude spends.

| Model | `"disabled"` is accepted | 400 error |
| --- | --- | --- |
| Claude Sonnet 5.6 | Never | Every effort level, and the same for `"between_tools"` |
| Claude Opus 5.5 | Never | Every effort level |
| Claude Haiku 5.5 | At `high` or below | `xhigh`, `max`, or a per-message change to another level |
| Claude Opus 5 | Below `xhigh` | `xhigh`, `max`, or a per-message effort change |

Encode those rules in one function that covers these four models:

```python
def thinking_args(model, effort, wants_off, varies_effort):
    can_disable = model in ("claude-haiku-5-5", "claude-opus-5")
    if (wants_off and can_disable and not varies_effort
            and effort not in ("xhigh", "max")):
        return {"thinking": {"type": "disabled"}}
    return {}  # omit the thinking field
```

Leaving the field out is the safe fallback. On Claude Haiku 5.5 and Claude Opus 5, sending `thinking: {"type": "adaptive"}` avoids the error too.

When the switch isn't available, reach for effort. Claude Opus 5.5 keeps adaptive thinking on permanently, so effort is its primary control over reasoning and cost. For Claude Sonnet 5.6 callers that ran without thinking on an earlier model, begin at `low`. Claude Haiku 5.5 thinks by default, its thinking counts toward `max_tokens`, and a lower effort level reduces that thinking with no change to the `thinking` field.